**Q: One of our Claude plugin marketplaces shows `"source": "gitlab"`. I thought I could still upload an extra Plugin into it by hand. Can't I?**

You can't. In the Plugins API, a marketplace's `source` field states where its Plugins come from. The values `github`, `gitlab` and `public_git` mean that the Plugins are synchronized from the Git repository the marketplace's owner connected, and such a marketplace accepts no uploads at all.

Uploaded Plugins belong in a marketplace whose `source` is `manual`. To see which ones you have, call `GET /v1/organizations/plugin_marketplaces` with `source=manual`. An upload that names no marketplace goes to the organization's library marketplace, which is an organization-owned `manual` one created the first time something is put in it.